Agents, memory stores, and memories are the resources that can be defined as code for Claude Managed Agents on Amazon Bedrock. A team on Claude Models on Google Cloud (Anthropic managed) or on Claude Platform on AWS can manage many of the resource types that Terraform covers for Claude Platform. In each case, the tool is the beta Terraform provider published in the Terraform Registry as `anthropics/anthropic`.